**A timing test that went wrong four ways**

A developer timed the old Claude API configuration in the morning and the new one at night, gave the second a different task list, used a client unlike the production one, and started with a cold prompt cache. Any gap between the two figures could come from those differences and not from the change. A sound comparison fixes each flaw: one run with the setups interleaved, identical tasks, a client that sees what production sees, and a warm cache.